**Which credentials to use for self-hosted sandboxes on AWS or Google Cloud**

Teams reaching Claude Managed Agents (beta) through Claude Platform on AWS or Claude Models on Google Cloud (Anthropic managed) authenticate on both sides with that cloud platform's credentials. The worker that executes the agent's tools in your self-hosted sandbox uses them, and so do the calls you make from your own machine. That replaces two things: the Claude API key for your own calls, and the Claude Console environment key, which isn't accepted on either platform.